Priya, a network engineer at a logistics firm, put Claude apps gateway on AWS behind an internal Application Load Balancer (ALB). Her first tester ran `/login` in the Claude Code CLI and got `Gateway hosts must be on your organization's private network; <host> resolves to the public (or unrecognized) address <ip>`, even though the balancer was internal.

The message means the gateway's hostname resolves to at least one public address. The `/login` private-network check passes only if every resolved address is private, so a single public record fails it. A dual-stack internal ALB causes this because it publishes AAAA records in a public range.

Priya has two fixes. She can create the ALB as IPv4-only by passing `--ip-address-type ipv4`, or she can serve the gateway under a separate internal-only DNS name that has no public AAAA record.